**Q: I've drafted plenty of protocols, and my reading is that the 2.3 Risk/Benefit Assessment heading in Anthropic's clinical-trial-protocol template stays empty. Is that correct?**

Yes. In `FDA-Clinical-Protocol-Template.md`, which ships with the clinical-trial-protocol skill in the anthropics/healthcare repository, the instruction under Section 2.3 reads: "No text is to be entered in this section; rather it should be included under the relevant subheadings below." The content goes into three subsections: 2.3.1 Known Potential Risks, 2.3.2 Known Potential Benefits, and 2.3.3 Assessment of Potential Risks and Benefits. Together they discuss the known risks and benefits, if any, to human participants.